**What's a quick test that provider errors make it through our gateway intact? This is for a Claude Desktop on 3P rollout.**

Send an oversized request through the LLM gateway, so that the provider rejects it, and look at what the client gets back. It should receive the provider's status code and the provider's error body. Check both, since the requirement for Claude Desktop on 3P (third-party) is that the gateway forwards the two unchanged.

Run the test before rollout. Where the provider's too-long error is what triggers compaction, a session compacts and retries only if that error arrives unchanged. The same check covers forwarding of rejected thinking blocks on models with preserved thinking.